**Our gateway isn't exposed to the internet yet. I assumed that means we can't add it to Claude Tag until the network work is finished. Right?**

You can register it now. In the **Connect a gateway** dialog on the **Federated agent access** page, choose the **Skip the check** option, fill in **Reason for skipping**, and click **Connect without the check**. This bypasses the connection check, the console's test that your gateway confirms each token belongs to your organization.

The skip stays visible afterward. In the **Gateways** table, the **Connection check** column reads **Skipped** where a tested gateway would read **Passed**, and the reason you typed appears under **Details**. Entering the same address again later runs the check, but it doesn't change that stored result.